Which kinds of condition can be placed on an update to a memory in Claude Managed Agents? Just one is supported: a match on the hash of the memory's content. Memory stores (public beta) hold text files that more than one writer may touch, so code that reads a file, edits it and saves it needs a way to avoid overwriting someone else's newer change. `client.beta.memory_stores.memories.update` in the Python SDK offers that through its `precondition` argument, and `content_sha256` is the sole type it supports.